A general counsel, Martin, is asked whether his team may use an AI tool for launch memos. He wants to know who is responsible for the result and whether the tool could send something without approval.

The README of the Product Counsel Plugin in Anthropic's claude-for-legal repository answers both points. It says every output is "a draft for attorney review — cited, flagged, and gated — not a legal conclusion." The plugin reads the documents, applies the team's playbook, finds the issues and drafts the memo. A lawyer then reviews, verifies and decides.

The README names three safeguards. Citations are tagged by source, so a reviewer knows which came from a research tool and which need checking. Privilege markers are applied conservatively so that nothing waives by accident. Consequential actions, namely filing, sending and executing, are gated behind explicit confirmation.